### One breached host, several tunnels

*Suspicious processes turned up on a host that has installs for our staging and production MCP tunnels (Claude Enterprise). Only staging looks touched. Respond for staging alone?*

Respond for both. When you suspect an intruder in a cluster or host that runs the tunnel stack, the compromise response applies to each tunnel with an install in that cluster or host. The scope follows where the installs live, so production is included even though it looks clean. Suspicion is sufficient to begin.

Infrastructure isn't the only trigger of this kind. A suspected intruder in an Owner's account, or in an Owner's session, also starts the compromise response.